Forty findings split into 3 blocking (🔴), 8 high (🟠), 15 medium (🟡) and 14 low (🟢), with 6 due this week: one color-coded line can carry all of that. Such a line should be scannable, and Anthropic's Claude for Legal dashboard template (`references/dashboard-template.md`) rates it the most valuable line on a dashboard. The template names it the summary stats and uses those numbers as its sample.